**How the email agent demo would find state templates and components**

File-based discovery is the planned way for the Claude Agent SDK email agent demo to pick up custom state types and components. Templates for UI state (persistent structured data) would be found in `ui-states/` and hot reloaded, and components would be found in `components/`. Stored state would be reachable over HTTP through GET and PUT endpoints. The undated TypeScript design proposal lists these as checklist items, none of them checked. The classes it plans in the same phases are `UIStateManager`, with get/set operations, and `ComponentManager`.